For a short project, a developer may prefer a Claude API key that expires instead of one that lasts indefinitely. Since July 8, 2026, that has been decided at creation time in the Claude Console, at platform.claude.com/settings/keys for API keys and platform.claude.com/settings/admin-keys for Admin API keys. The options were a preset, a custom duration, and **Never**. A warning email from Anthropic goes to the creator for lifetimes of 7 days or more, and existing keys stayed as they were. The feature is called key expiration.